# Worked example: finishing an intake from uploaded statements

This example follows the instructions of the prospect-intake skill in Anthropic's Claude for Financial Advisors plugin. An advisor has uploaded statements for a prospect named Dana Ortiz, and the firm has both Redtail and Wealthbox connected as CRMs.

**Completing the memo.** Claude drafts the What-to-Expect Memo (output C) and reaches the section "Who You'll Hear From, and When". The advisor hasn't said who follows up or when, so Claude asks for the real contact and timeline before finalizing. The skill forbids a made-up name or turnaround time, and it forbids promising a specific outcome.

**Checking the review.** The /compliance review runs on the memo and on the Prospect Summary (output A). Suppose the summary needs no changes. Its redraft is still written, and the intake remains unfinished until these four files exist:

- `prospect-summary-compliance-analysis.md`
- `prospect-summary-compliance-redraft.md`
- `what-to-expect-compliance-analysis.md`
- `what-to-expect-compliance-redraft.md`

From this point, whenever Claude hands back, attaches or offers to send A or C, it names the redraft and never the original. Any file list says which file goes to Dana, because an undifferentiated list of original and redraft is how the pre-compliance draft gets sent by mistake.

**Finding the contact.** Since the files were uploaded, the CRM step begins with Claude looking for a CRM's tools. There are two systems, so it asks which is the book of record, and the advisor answers Wealthbox. Claude searches it for Dana and confirms the match.

**One confirmation.** Claude presents a single summary: attach A, the Analyst Handoff (output B) and C to the confirmed contact in Wealthbox. Had there been no existing contact, the summary would have proposed creating one and attaching the outputs there. One yes from the advisor covers the whole batch, with no document-by-document approvals.